Rotating every tunnel's Beta token, permanently archiving those marked "This is a beta tunnel" through the beta tunnel steps, and finally checking each tunnel make up one branch of the Claude Enterprise MCP tunnel leak response. An Owner does the rotations and gets in touch with the Anthropic account team, once all active Tunnels API keys are revoked. The branch belongs to research preview tunnels whose page shows a **Beta token** or says "Use connect tokens for this tunnel", and its trigger is a possibly exposed Tunnels API key.